The sign-in code for a language-flashcard website is written, and its developer wants proof that the login flow works before strangers use it. The site uses Sign in with Claude, the beta service that lets people sign in to an app with a Claude account, through an OAuth app created in the Claude Console.

The test is to go through the flow as a real user would. A new app admits only its test users, so he signs in as one of them; having created the app, he is already on that list. Two things tell him the integration works. First, Claude's approval page, where a person approves the sign-in, should display the flashcard app's name. Second, the token response that his code receives should hold an `id_token`. With both confirmed, he can move on to publishing the app for review.